**Questions and answers on tools for Claude Managed Agents over raw HTTP**

All answers assume the Managed Agents beta, sent with the header `anthropic-beta: managed-agents-2026-04-01`.

**Which request decides what tools my agent has?**
The one that creates the agent. Send a `tools` array in the JSON body of `POST https://api.anthropic.com/v1/agents`, at the same level as `name` and `model`. A session may override it for that session only, using the `agent_with_overrides` form of `agent`.

**How do I give an agent the built-in tools?**
Put an entry with `"type": "agent_toolset_20260401"` in `tools`. The entry takes two further fields: `default_config`, an object of defaults, and `configs`, an array of settings for individual tools.

**Can I keep `web_search` while dropping `web_fetch`?**
Yes. `bash`, `web_fetch` and `web_search` are each addressable by name in `configs`, and each has its own `enabled` switch. Turn a web tool on only when the job as described needs the web.

**What is the change for an agent that must not have `bash`?**
Add one object to the `configs` array of the toolset entry:

```json
{
  "type": "agent_toolset_20260401",
  "default_config": { "enabled": true, "permission_policy": { "type": "auto" } },
  "configs": [
    { "name": "bash", "enabled": false },
    { "name": "web_fetch", "enabled": false },
    { "name": "web_search", "enabled": false }
  ]
}
```

The first object in `configs` removes `bash`. The other two keep the web tools off.

**What does the `permission_policy` line mean for my client?**
Writing `"permission_policy": { "type": "auto" }` inside `default_config` selects the `auto` policy, under which a tool call can be held until you approve it.

**My job runs overnight. Should the script approve paused calls automatically?**
No. With nobody watching, respond with `deny`. Never reply `allow` to every call that pauses.